**While writing types for the Claude API's beta Academy Enrollments, I ran into something called an actor. How many kinds of actor do I need to account for?**

One. The `BetaAcademyEnrollmentActor` type has a single variant, `BetaAcademyEnrollmentUserActor`. The Claude API's beta reference writes the definition like this:

```
BetaAcademyEnrollmentActor = BetaAcademyEnrollmentUserActor
```

No other alternative appears on the right-hand side, so the user actor is the only case your types have to cover. That differs from `BetaAcademyEnrollmentStatus`, the status type for the same Academy Enrollments, which has four variants. Both types are documented with `BetaAcademyEnrollment`, the object that holds one member's record in one Claude Academy course.